Short-lived JWT signatures are the practice that the Zoom plugin for Claude recommends for the Zoom Meeting SDK. The token is generated just before joining, with `iat` placed 7200 seconds (2 hours) in the past and `exp` placed 10 seconds in the future. The near expiry serves security, and the backdated `iat` satisfies Zoom's requirement that `exp - iat` be at least 2 hours.

```javascript
// Generate token just before joining
const iat = Math.floor(Date.now() / 1000) - 7200;  // 2 hours in past
const exp = Math.floor(Date.now() / 1000) + 10;    // 10 seconds from now
```